`error_code` takes one of six values when the Claude API's web search tool fails:

- `too_many_requests`: the rate limit was exceeded
- `invalid_tool_input`: a search query parameter is invalid
- `max_uses_exceeded`: the tool was used more than the maximum number of times
- `query_too_long`: the query is over the maximum length
- `request_too_large`: the search request is too large, typically from a long domain filter list
- `unavailable`: an internal error occurred

The field belongs to the `web_search_tool_result_error` object, which is returned within an HTTP 200 response.